# Design note: who gets through a gateway under Claude Desktop single sign-on

With single sign-on, access from Claude Desktop to an LLM gateway rests on identity, and no shared API key is distributed. Each person signs in through the browser with a work account from Microsoft Entra ID, Okta, or another OpenID Connect (OIDC) provider. Claude Desktop then sends that person's token on every request, and the gateway checks it to confirm who the user is. Two settings decide who is admitted, and each one is wide until someone narrows it.

**At the identity provider: which people can sign in.** In Entra ID, the application registered for Claude Desktop is open by default to anyone in the tenant. Limiting it to chosen people is done in Entra, by restricting the app to a set of users.

**At the gateway: which tokens count.** The gateway should accept a bearer token only if your tenant issued it for this application. The audience check covers the "for this application" half. In LiteLLM it is one required line under `environment_variables` in `config.yaml`:

```yaml
JWT_AUDIENCE: YOUR_CLIENT_ID
```

`YOUR_CLIENT_ID` is the Application (client) ID from the registration. If the line is absent, a token issued to any application in the tenant is accepted.

**On other gateways.** Kong, Envoy, and Azure API Management need an equivalent JWT (JSON Web Token) validation policy built from the same three values that LiteLLM uses with Entra ID:

- JWKS URL, for the public keys: `https://login.microsoftonline.com/YOUR_TENANT_ID/discovery/v2.0/keys`
- Audience: `YOUR_CLIENT_ID`
- Issuer: `https://login.microsoftonline.com/YOUR_TENANT_ID/v2.0`

LiteLLM additionally needs user records, and the step of creating them is skipped on these other gateways.